Anthropic's open-source `claude-api` skill is an Agent Skill that hands Claude reference material for building with the Claude API and Claude Managed Agents (beta). Its supported languages are Python, TypeScript, C#, Go, Java, PHP, Ruby and cURL. Rust, Swift and C++ are not supported. For projects written in one of those three languages, the skill provides cURL/raw HTTP examples instead of SDK documentation.